"Use a workflow to…" is a direct prompt request that Claude treats as an opt-in to a dynamic workflow, meaning orchestration as a script instead of turn-by-turn work. From the Claude Agent SDK, plain wording like this is all the prompt needs, with the `Workflow` tool allowed in `allowed_tools`. The interactive Claude Code CLI adds two more things: a keyword trigger and an `/effort ultracode` mode. Dynamic workflows require Claude Code v2.1.154 or later.